Diego has been pasting certificates into each runner container by hand. He can bake them into the image instead.

For Claude Code's self-hosted Agent Proxy (public beta), he places `interception-ca.crt` and `serving-ca.crt`, the proxy's two certificate authority (CA) certificates, next to the runner image's Dockerfile. For a proxy on a VM, the CA script left them in `/etc/agent-proxy`, and he copies only those two files from that folder. These lines go before `ENTRYPOINT` and any `USER` line:

```dockerfile
COPY interception-ca.crt serving-ca.crt /usr/local/share/ca-certificates/agent-proxy/
RUN cd /usr/local/share/ca-certificates/agent-proxy \
 && ! grep -q 'PRIVATE KEY' ./*.crt \
 && (for f in ./*.crt; do [ "$(grep -o -- '---BEGIN' "$f" | wc -l)" = 1 ] || exit 1; done) \
 && chmod 755 . && chmod 644 ./*.crt \
 && update-ca-certificates \
 && cat ./*.crt > /etc/ssl/agent-proxy-cas.pem \
 && chmod 644 /etc/ssl/agent-proxy-cas.pem
ENV NODE_EXTRA_CA_CERTS=/etc/ssl/agent-proxy-cas.pem \
    SSL_CERT_FILE=/etc/ssl/certs/ca-certificates.crt \
    REQUESTS_CA_BUNDLE=/etc/ssl/certs/ca-certificates.crt
```

They update the system CA bundle, join the CAs into `/etc/ssl/agent-proxy-cas.pem`, and point programs at both.